**Troubleshooting: missing account or skills after a move to Claude Enterprise**

These entries apply to employees whose company has claimed its email domain, which brings Claude accounts on that domain into its Claude Enterprise organization.

**Symptom: the new account has none of my old conversations or projects.**
The 30-day migration window may have closed before you chose an option, in which case you were assigned a fresh account by default. Choosing to start fresh gives the same result. The deadline appears in a reminder delivered by email and shown in the product, so anyone still inside the window can check there for the date.

**Symptom: I can't use my personal account, although I migrated my conversations.**
This is expected. A domain claim deactivates the original personal account whichever path the member took, including migration.

**Symptom: my custom skills are gone.**
First identify which kind of move happened, because the two behave differently.

- If your personal account moved into the organization through a domain claim, custom skills were not transferred, regardless of whether you brought your history or started fresh. The way to keep them is to export them before migrating.
- If your whole organization migrated from Claude Team to Claude Enterprise, members' skills are retained. They come back once an administrator re-enables them, so ask your admin to do that.

**Still stuck?**
Contact the administrator or help channel named in your company's announcement of the claim.